A paralegal who looks after his small firm's software has been asked to write a short note telling colleagues when to run the setup interview in the legal-builder-hub plugin from Anthropic's claude-for-legal repository.

The `cold-start-interview` skill lists three occasions in its description. One is a fresh install. Another is when the user says "get me started" or "what should I install". The third is re-running the integration-availability check after an MCP connector has been added or removed. The skill's argument hint shows two optional arguments:

```
argument-hint: "[--redo] [--check-integrations]"
```

His note can explain that `--redo` runs the interview even when the plugin is already configured, and that `--check-integrations` is the one to reach for after a connector change, since it repeats only the integration check.